A new conversation with Claude can already know something the user mentioned in an earlier chat, and so can a task handed to Claude Cowork in the cloud. People on Free, Pro, Max, and Ultra plans get this without turning anything on, across the web, Claude Desktop, and an up-to-date version of Claude Mobile, whereas availability for Team and Enterprise members depends on their owners. The feature that carries context forward like this is Claude's memory.